**Why the same "[PTC]" line printed three times**

Three identical log lines reading "[PTC] Tool called from code execution environment: get_custom_budget" appeared after one Claude API response in a November 2025 Claude Cookbook run on `claude-sonnet-4-6`. The repetition reflected three separate calls: Claude's script had called the tool for three employees, the response held three Tool Use blocks (one entry per tool call), and each block got its own line ending in the tool's name. The lines were written by the cookbook's Python agent for Programmatic Tool Calling (PTC), which recognizes calls that come from Claude's code and logs every one of them.